**Q: Checking my memory of the Zoom plugin's sample AI pipeline: audio, video and transcript all get fed into one GPT model, right?**

That's mistaken. In the example AI pipeline architecture from the AI Integration guide of the partner-built Zoom plugin (in Anthropic's knowledge-work-plugins repository), each stream from RTMS, Zoom's real-time media streams, has its own processor. The audio stream goes to speech-to-text, with Deepgram named as the service. The video stream goes to face/OCR detection, where OCR means optical character recognition, and no vendor is named for that stage. Only the transcript stream goes to the NLP (natural language processing) pipeline, which is labelled OpenAI GPT. So GPT handles one of the three branches, while audio and video are processed separately.